Only one of the two 5.6 models is covered when an Azure-hosted Microsoft Foundry app wants to redeem a refusal's token on a retry. A developer designing that retry can plan around Claude Sonnet 5.6 but shouldn't assume the same of Claude Opus 5.6, which Microsoft Foundry (hosted on Azure) doesn't list. Microsoft Foundry (hosted on Anthropic) lists both. The token belongs to fallback credit, the beta Messages API feature that avoids paying to cache a conversation twice.